**`Stream`: annotation, processor, PTZ and phone functions**

`Stream` in the Zoom Video SDK for Web, returned by `client.getMediaStream()`, covers more than video, audio and screen share. The Zoom plugin's "Singleton Hierarchy: Navigation Guide" adds four groups to it: annotation, processors for custom effects, PTZ (pan-tilt-zoom) camera control and phone functions. The three far-end camera control methods each take a `userId`.

```
Annotation: startAnnotation(...), stopAnnotation(),
  getAnnotationController(), canDoAnnotation()
Processor: createProcessor(params), addProcessor(processor),
  removeProcessor(processor), isSupportVideoProcessor(),
  isSupportAudioProcessor(), isSupportShareProcessor()
PTZ: controlCamera(option), requestFarEndCameraControl(userId),
  approveFarEndCameraControl(userId), declineFarEndCameraControl(userId)
Phone: inviteByPhone(country, phone, name), cancelInviteByPhone(...),
  hangup(), isSupportPhoneFeature()
```